`tasks/get` serves to confirm a cancellation under Model Context Protocol (MCP) proposal SEP-1686 (Tasks, created 2025-10-20). Since `notifications/cancelled` gives no confirmation of receipt, the requestor that started the task SHOULD keep polling after sending it, to check that the task reached `cancelled`:

```json
{"jsonrpc":"2.0","id":3,"method":"tasks/get","params":{"taskId":"<id>","_meta":{"modelcontextprotocol.io/related-task":{"taskId":"<id>"}}}}
```

If the task does not transition within a reasonable timeframe, the requestor MAY assume the cancellation was not processed. SEP-1686 is a historical record of the experimental tasks feature in the `2025-11-25` specification.